Should a Claude API response still contain a fetched page after a code execution call has finished processing it? By default it does. The developer can change this for fetch results that were consumed by a completed code execution call in the same response, using the web fetch tool's `response_inclusion` parameter. Left unset, its value is `"full"`. Using the parameter means selecting tool version `web_fetch_20260318` or later.